Claude in Chrome is presented in Anthropic's "Cowork Workshop: Foundations" webinar as the way to use Cowork with web apps and dashboards. Cowork is the mode of Claude that, in Anthropic's words, "goes beyond chat to delegate real, multi-step work." The webinar covers Claude in Chrome under the topic "Use Cowork wherever your work lives", alongside Claude for M365, which handles in-document editing.